**The thumbs-down button under a Claude Tag reply**

Selecting the thumbs-down button beneath one of Claude Tag's replies in Slack also mutes the thread that the reply is in. It is one of two ways to mute a thread; the other is the `!mute` command, which silences one thread at a time. Anyone about to select thumbs-down on a reply should expect Claude to be muted in that conversation afterward.